Over several months, a graduate student on the Pro plan built up dozens of conversations with Claude Sonnet 4.6 about her thesis on medieval trade routes. On learning that the model was removed from Claude's model selector, she fears those conversations went with it.

They didn't. When Sonnet 4.6 stopped being selectable in Claude on December 8, 2026, on the Free, Pro, Max, and Ultra plans, existing Sonnet 4.6 chats stayed in users' accounts and nothing was deleted. Her thesis discussions are still there to open and read. What changes is the model that answers: as she continues one of those chats, it moves to Claude Sonnet 5.5 or her default model. Because not every chat switches automatically, Anthropic recommends choosing Sonnet 5.5 in each one.